**New to the Claude API here. What goes in `tools` if I want Claude to call my database function from a script it writes?**

You're describing programmatic tool calling, and the array needs two kinds of entry. One is the code execution tool, version `code_execution_20260120` or later. The other is your custom tool with a `name`, a `description`, an `input_schema`, and `allowed_callers`, which names code execution as the context it is called from. Use the description to say what the tool returns. In Python:

```python
tools=[
    {"type": "code_execution_20260120", "name": "code_execution"},
    {
        "name": "query_database",
        "description": "Execute a SQL query against the sales database. Returns a list of rows as JSON objects.",
        "input_schema": {
            "type": "object",
            "properties": {
                "sql": {"type": "string", "description": "SQL query to execute"}
            },
            "required": ["sql"],
        },
        "allowed_callers": ["code_execution_20260120"],
    },
]
```